"Harder to replicate" and "harder to leave" describe two different protections for a Scale-stage startup's product. Being hard to leave comes from user workflow lock-in, which grows as customers run the product inside their daily operations. Being hard to replicate comes from compounding data network effects, built up as user feedback drives one improvement after another. This distinction appears in Anthropic's guide "The Founder's Playbook: Building an AI-Native Startup."